**Build time and run time in per-session sandbox images**

Two of the ways to give each Claude Managed Agents (beta) session its own self-hosted sandbox begin with a container image, and it helps to separate what happens when the image is built from what happens when a session runs.

With a spawn script, which the `ant` CLI calls to launch a sandbox, you supply the base image. It must provide `/bin/bash`. The build needs `curl` for one purpose, fetching the `ant` release:

```dockerfile
FROM your-base-image
ARG ANT_VERSION=2.24.0
ARG TARGETARCH
RUN ARCH=$([ "$TARGETARCH" = "arm64" ] && echo arm64 || echo amd64) && \
    curl -fsSL "https://github.com/anthropics/anthropic-cli/releases/download/v${ANT_VERSION}/ant_${ANT_VERSION}_linux_${ARCH}.tar.gz" \
    | tar -xz -C /usr/local/bin ant
WORKDIR /workspace
VOLUME /workspace
ENTRYPOINT ["ant", "beta:worker", "run"]
```

The architecture is settled during the build as well: `arm64` when `TARGETARCH` says so, and `amd64` for any other value. The session's identity arrives later. When the sandbox starts, it reads the session details from environment variables, serves that session alone, and exits.

With the `cma-sandboxes` Helm chart on Kubernetes, Anthropic publishes the image: Alpine Linux carrying `bash`, `curl`, `jq`, and `ant`. Run time is closed to installation, because the root filesystem is read-only and the user isn't root. A tool such as Python has to enter at build time. You build both of the chart's images from the repository at the release's tag, push them to your registry under the names `cma-sandbox` and `cma-dispatcher` with the chart's version as the tag, and set `image.registry` to that registry. If digests are pinned, they must come from your own images.